# `scoped_api_key_deleted` (Claude Compliance API activity type)

`scoped_api_key_deleted` records that a scoped API key was deleted. It is one of the activity types that Anthropic's Compliance API returns from `GET /v1/compliance/activities`, as a `ScopedAPIKeyDeleted` object. Three fields describe the key:

- `api_key_id` (string): the tagged ID of the deleted key.
- `api_key_name` (string): the name of the deleted key.
- `scopes` (optional array of strings): the scopes that the deleted key had.

The object also carries an `actor`.